When a skill in the Claude for Manufacturing plugin works out a value instead of reading it, the next skill in the chain receives more than the value. It also receives the origin of that value, such as the file, the page, the record or the earlier job behind it. This record of origin is called provenance, and the plugin's handoff contracts, kept in anthropics/claude-plugins-official, require it on every derived field.